# For agent authors: getting `web_fetch` to read the page you intend

If you build agents on a self-hosted Claude Managed Agents server where the operator has enabled web tools, four rules shape how `web_fetch`, the tool that reads web pages, treats your links.

**Put the link where it counts.** A URL is eligible only if it came from a user message, a custom tool result, a search result or a page that was already fetched. Suppose you write a style guide's address into the system prompt, or store it in a file. The agent can't fetch it from either place, and the same holds for an address that shows up only in an MCP tool result. Sending the URL in a user message solves all three cases.

**Stay inside both sets of limits.** Your agent's own web search and web fetch restrictions work as on the hosted service. The operator may also have set `web_tools` limits for every agent. If your agent lists a domain that the server doesn't allow, the server refuses to save it.

**Don't look to the sandbox.** The inference provider performs the fetch outside your sandboxes. Opening or closing a sandbox network rule has no bearing on whether a page can be read.

**Count your fetches.** Every fetch adds a model request, and the inference provider bills for it, so eight fetches mean eight additional requests. Long pages may also be read only in part, because the operator can use `web_tools.max_content_tokens` to limit how many tokens of each page the model reads.